The container image for a city tour company's walking-route agent is finished. What is missing is the Python loop on the server that waits for sessions and starts one container for each.

The Python SDK's poller for Claude Managed Agents (beta) fills that gap for self-hosted sandboxes. It authenticates with the environment key, which is used both for the client and for the poller:

```python
environment_key = os.environ["ANTHROPIC_ENVIRONMENT_KEY"]
environment_id = os.environ["ANTHROPIC_ENVIRONMENT_ID"]
async with AsyncAnthropic(auth_token=environment_key) as client:
    async for work in client.beta.environments.work.poller(
        environment_id=environment_id,
        environment_key=environment_key,
        auto_stop=False,
    ):
        await launch_container(work)
```

`launch_container` is the company's own function, called once per claimed work item. Passing `auto_stop=False` leaves the stop call to the launched sandbox. The environment key, which gives access to every session in the environment, remains in this host process and is never forwarded; the sandbox receives the work item's secret.